# Handover memo: our Claude Managed Agents reviewer, in TypeScript

You are inheriting a code reviewer built on Claude Managed Agents. It consists of two objects, both created through the SDK's `client.beta` namespace. The agent is the persistent, reusable definition, and a session is one run of it.

The agent holds the model, the system prompt and the tools:

```typescript
const agent = await client.beta.agents.create({
  name: "Code Reviewer",
  model: "claude-opus-5-6",
  system: "You are a senior code reviewer.",
  tools: [
    {
      type: "custom",
      name: "run_tests",
      description: "Run the test suite",
      input_schema: {
        type: "object",
        properties: {
          test_path: { type: "string", description: "Path to test file" },
        },
        required: ["test_path"],
      },
      permission_policy: { type: "auto" },
    },
  ],
});
```

I trimmed the array to `run_tests`, the tool we wrote ourselves; `type: "custom"` marks it as ours. Its schema is an object with one required string, `test_path`. The full agent also lists the built-in `agent_toolset_20260401` entry in that same array. Keep this create call in setup, out of the request path, and store the ID.

Each review gets a session with `environment_id`, `async_tools`, `title` and `resources`, pointing back to the agent by ID and version:

```typescript
const session = await client.beta.sessions.create({
  agent: { type: "agent", id: agent.id, version: agent.version },
  environment_id: environment.id,
  async_tools: { type: "enabled" },
  title: "Code review session",
  resources: [
    {
      type: "github_repository",
      url: "https://github.com/owner/repo",
      mount_path: "/workspace/repo",
      authorization_token: process.env.GITHUB_TOKEN,
      checkout: { type: "branch", name: "main" },
    },
  ],
});
```

To review different code, edit the `github_repository` resource: `url` names the repository, `checkout` selects the branch, and `mount_path` sets where it is mounted. The token is read from the `GITHUB_TOKEN` environment variable. Should one run need another model, prompt or tool list, the `agent_with_overrides` form of `agent` changes them for that session only.